Tomás builds a desktop assistant that connects to many Model Context Protocol (MCP) servers, each with its own sign-in provider. When a login response comes back, his code cannot tell which provider actually sent it.

The mechanism that fits is the issuer (`iss`) parameter from MCP proposal SEP-2468, created 2026-03-25 and now Final. Following RFC 9207, it recommends that MCP authorization responses include an explicit `iss` value and requires clients to validate it. The value binds each response to the identity of one authorization server.

With it, Tomás's client can detect a response from an unexpected issuer and reject it. This mitigates authorization mix-up attacks, in which a response gets associated with the wrong server, and makes the protocol more robust where several identity providers are in play. The current MCP specification holds the authoritative requirements.